**Decision guide: keep exploring, share, or export a Claude Design project**

Claude Design, where Claude builds visual work on a canvas beside your chat, offers several next steps once a draft exists.

**You doubt the direction.** Tell Claude, "Save what we have and try a completely different approach." It saves the current project and confirms the location, so earlier iterations stay easy to reference in the conversation. Claude Design doesn't have version history yet.

**Colleagues need to see or change it.** A design begins private to you. Click "Share" and pick who can open it and what they may do, which can be viewing, commenting, or editing. Sharing settings are changed on web or desktop, not in the iOS or Android app.

**You need the design outside Claude.** The "Export" button in the upper right corner lists Download as .zip, Export as PDF, Export as PPTX, Export to Google Slides, and Export as standalone HTML.

**The work continues in another product.** The same button sends designs to Adobe Experience Manager, Adobe for Creativity, Adobe Journey Optimizer, Base44, Canva, Gamma, HubSpot, Hyperframes, Lovable, Miro, Netlify, Replit, v0, Vercel, and Wix.

**You're weighing more iterations.** Design activity draws on the same usage pool as your other work with Claude, Claude Code included. The separate weekly allowance that Claude Design once had no longer applies, and everything counts toward your plan's shared limits. Many iterations or a large codebase consume more. At the limit, Claude Design is unavailable until the reset, though you can continue if you've enabled usage credits.